**Worked example: studying compound interest with a chart from Claude**

Priya is learning how compound interest works, and the formula alone has not made the idea clear to her. She opens Claude on the web, one of the two platforms (desktop is the other) where Claude's in-conversation visuals are available in beta.

She writes: "Build an interactive chart that shows how savings grow over time with compound interest." A request like this matches what the visuals are for. Claude builds diagrams, charts, and interactive visuals in a conversation to assist with the user's understanding, and understanding is Priya's goal.

The chart appears in the chat. Claude generates such visuals using HTML and SVG, and that is the reason Priya can interact with the chart without leaving the conversation.

After exploring it, she has a question: "Why does the curve get steeper in the later years?" Follow-up questions about a visual are supported, so she asks it in the same conversation where the chart was built.

Her next message is a change request: "Add a second line for simple interest so I can compare the two." Claude can adjust a visual as the discussion moves along, which lets the chart follow what Priya wants to learn next.

The exchange uses three things a person can do with one of these visuals: interact with it, ask about it, and have Claude modify it.